**A page stays unreachable in Claude Tag after adding a domain**

An admin may add a domain entry or a connector for a site and still find that Claude can't load its page in a Slack channel. If the Claude Tag session is in an Anthropic-hosted environment and the request came from Claude's built-in fetch tool, those additions have no effect on the block. What helps is assigning the channel an environment that permits the host, followed by a retry in a new thread. The wording that identifies this case is "blocked by the network egress proxy".